Migrating a manufacturer's decades-old system to a modern language under engineers' review is one hypothetical job Anthropic gives for an agent. Another is testing a financial services firm's controls before an audit and reporting what needs fixing. A third places an agent inside a project management tool, where it drafts a campaign brief based on a project's tasks and files and hands it back for review. Anthropic uses these scenarios, none of them a reported deployment, to illustrate long-running complex work spanning many systems, for which it calls Claude Managed Agents ideal.